The default Opus model in Claude Code changed on July 24, 2026, when version 2.1.219 shipped. The new default offered a 1M context window, and it supported fast mode at a price of $10/$50 per million tokens (Mtok). That model was Claude Opus 5, which is identified by this model ID:

```
claude-opus-5
```